**Decision guide: four situations in a Zoom meeting and webhook service**

The Zoom plugin, a partner-built Claude plugin in anthropics/knowledge-work-plugins, contains a reference called "Meeting + Webhooks + OAuth Refresh Orchestration". Its recommendations can be matched to the situations a developer meets while building a service that creates meetings and tracks them by webhook.

| Situation | What the guide says to do |
|---|---|
| Creating a meeting with Server-to-Server OAuth | Pass an explicit host `userId` or email instead of relying on `me` |
| Verifying webhook signatures in Express | Capture the raw request body in `express.json({ verify })` and verify with it |
| Events arriving out of order | Accept them, keep `last_event_ts`, and reject stale writes when necessary |
| Webhook lag or failures detected | Have a reconciliation worker poll REST meeting status |

**Is the app authenticating with Server-to-Server OAuth?** If so, the host goes into `POST /v2/users/{userId}/meetings` as a real user ID or email address. The value `me` should not be depended on for this kind of meeting creation.

**Does the receiver run on Express?** The signature check then needs the raw body, the request content as it was received. The `verify` option of `express.json` is where the guide says to capture it.

**Did an older event turn up after a newer one?** Out-of-order delivery is something the processor should accept. The stored `last_event_ts` value gives it a basis for judging whether a write is stale, and a stale write is rejected when necessary.

**Are webhooks late or failing?** For this condition the guide advises adding a reconciliation worker, a process that asks Zoom's REST API for the meeting status by polling. The trigger for that polling is detected lag or failure in webhook delivery.

The first two rows are runtime setup notes in the guide, and the last two belong to its event processing rules.